**How far Claude's access reaches in a Reco tenant**

Access "never exceeds what that credential is already authorized to see": this is the limit that the Reco listing in the Claude marketplace states for its connector, and it applies to both ways of connecting. For automated workflows, the option is a scoped API key. With OAuth, the connection instead reflects the permissions the user already holds in Reco. Both routes lead to Reco's MCP (Model Context Protocol) server, which joins Claude to the tenant.